**Q: Our server has no state enum, just a bunch of flags spread around. How would the Claude Security plugin's Early Reachability Audit describe its protocol state machine?**

A: As the code implements it. The audit, stage 2 of the plugin's attack-surface-analysis skill, recovers the state variables, the dispatch structure and the guards that consult state, then records the states, the transitions and which handlers run in which states. All of this comes from the code, not from documentation. Scattered flags are an anticipated case: the audit's instructions note that state is often implicit, held in scattered variables rather than an enum. In that case it records the variables and their write sites "rather than inventing a clean automaton".